Anthropic's `build-mcp-app` skill names five signals that justify adding a widget to an MCP tool. A form suits structured input that Claude can't reliably infer. A picker or table suits a list that Claude can't rank, such as files, contacts or records. A confirm dialog suits destructive or billable actions. A display widget suits spatial or visual output such as charts, maps, diffs and previews. Progress or live status suits a long-running job that the user wants to watch. When none applies, the skill says to skip the widget.